A cycling-coach app analyzes a whole season of ride files, answering the slow call as "running" and delivering the report later. The developer has just moved the request to `client.beta.messages.create` to adopt a beta feature, and the annotations still name the old types. She needs the replacements for her Python worker and her TypeScript server.

The pattern is async tools on the Claude Messages API, and both SDKs have beta types with `status` and the wait tool. Python takes four names from `anthropic.types.beta`:

```python
from anthropic.types.beta import (
    BetaContentBlock,          # was ContentBlock
    BetaMessageParam,          # was MessageParam
    BetaToolResultBlockParam,  # was ToolResultBlockParam
    BetaToolUnionParam,        # was ToolUnionParam
)
```

TypeScript uses `Anthropic.Beta.BetaContentBlock`, `Anthropic.Beta.BetaMessageParam`, `Anthropic.Beta.BetaToolResultBlockParam` and `Anthropic.Beta.BetaToolUnion`. The tool union differs between the languages: it ends in `Param` only in Python. The request must also send the beta feature's header. A program that uses async tools alone needs neither the beta call nor a header.